CodeRabbit's integration of Claude into its code review platform went smoothly, according to Anthropic's case study of the company. The case study credits two things on Anthropic's side: a modern SDK (software development kit) architecture and clear API specifications. These allowed CodeRabbit to bring in Claude's capabilities rapidly while it maintained reliable infrastructure and consistent performance at scale.